**Declaring a function that accepts the extra response properties**

*Writing a small helper, `logUnknown(extras ???)`, for the Anthropic Go SDK, and I plan to pass it `message.JSON.ExtraFields`. My guess was `map[string]any`. Right?*

Not quite: the type is `map[string]respjson.Field`. Keys are property names, and each value is a `respjson.Field`, on which `Raw()` returns the property's raw JSON as a string. The map holds the properties of a Claude API response that the struct doesn't define, so it is the place for undocumented ones. With `message` as the result of `client.Messages.New()`, an ordinary loop lists them:

```go
for name, field := range message.JSON.ExtraFields {
	fmt.Println(name, field.Raw())
}
```

A property the struct does define has its own `JSON` entry instead, such as `message.JSON.ID`.